A law librarian supporting an in-house team is asked to check the references in a review of a proposed AI use. Some came from a research database, one from a colleague's email, and one from a web search, and she needs to tell them apart.

The use-case-triage skill in Anthropic's claude-for-legal ai-governance-legal plugin has Claude label where each citation came from. Citations not drawn from model knowledge keep their own tags:

- `[registry]`: the practice profile's use case registry
- `[Westlaw]`, `[EUR-Lex]`, `[regulator site]` or the MCP tool name: retrieved from a connected legal research tool
- `[web search — verify]`: web search
- `[user provided]`: supplied by the user

Model-knowledge citations use a separate set of tiers: `[settled]`, `[verify]` and `[verify-pinpoint]`. The skill says never to strip or collapse the tags, so the labels stay in the output she receives.